**My Admin API key has `read:plugins`. I passed our sister organization's ID as `organization_id` to look at their plugin version and got a 404. Shouldn't that scope cover it?**

It doesn't. On the Get Plugin Version endpoint of the Claude Plugins API (`GET /v1/organizations/plugins/{plugin_id}/versions/{version}`, Claude Enterprise only), reading a different organization is reserved for a key with the `read:org_audit` or `read:compliance_org_data` scope that was created for all of a parent organization's linked organizations. Such a key can name a child of that parent.

Every other key, including one with only `read:plugins`, may pass just its own organization's ID in `organization_id`. Naming any other organization returns a 404, which is the response you saw.